The viaNexus vAST MCP (Model Context Protocol) server, which delivers financial data from the viaNexus marketplace to AI agents, provides six tools. They are `current_date`, `get_rule`, `create_rule`, `delete_rule`, `search` and `fetch`. Three of the six have names ending in `_rule`. The letters vAST stand for viaNexus Agentic Service Technology.